The token counting API estimates the tokens in a Claude API request before that request is sent. It looks ahead, while a second source of figures looks back: the `usage` field, which every Claude API response carries and which reports what the request consumed. A developer planning a long prompt can get an estimate from the token counting API first and then read the consumed amount from `usage` once the response arrives.